# Handover note: network errors after moving an MCP server

To the next engineer on call. We run a Claude Enterprise MCP tunnel from the Helm chart with its egress policy turned on. Today the docs server moved to a new address, and the tunnel's proxy, which forwards requests along each route to an MCP server, logged two kinds of errors. (These steps would apply to a research preview tunnel only on release 3.0.0 or later.)

**Resolved: `upstream connection failed`.** The checks for this message and for `DNS lookup failed` are identical, and they are run from the proxy's pod: the route's host and port, DNS, and any firewall or network policy. Host, port, and DNS were fine. The server was absent from `networkPolicy.egress.mcpServers`, the top-level chart value that must include it when the egress policy is on.

That list was empty. Adding a first entry switches off the default rule that allows all pods in the release's namespace, so I entered our two other MCP servers along with the docs server, then applied the change.

**Open: `IP validation failed`.** Someone proposed disabling IP validation. Please leave it on. From a pod in the cluster, find the address behind the hostname:

```bash
dig +short docs-mcp.example.corp
```

On an install that doesn't use Helm, the same lookup runs on the proxy's host. Confirm that the result is the server's legitimate address, and only then allow another address range and apply the change.